Customers of a booking app report that pages load slowly and occasionally fail. Lena, a backend developer, wants to spot recurring errors in the logs, pick out the sluggish calls, and compare a good run with a bad one. Her team observes the app through Grafana.

Four tools in the Grafana MCP Server, a plugin listed in the Claude marketplace on claude.com, are named for work on logs, traces and requests. For logs there are `find_error_pattern_logs` and `analyze_loki_labels`. For traces there is `diff_tempo_traces`, and for requests there is `find_slow_requests`.

Matched to Lena's list by name, `find_error_pattern_logs` suits the recurring errors, `find_slow_requests` suits the sluggish calls, and `diff_tempo_traces` suits the comparison. The plugin is an MCP server that gives access to Grafana, and she can add it with the "Add to Claude" link on its listing.